An IT administrator, Farida, is filling in the redirect field for an OAuth client that engineers will use to test an MCP server from the terminal. She types an address starting with `localhost`, and sign-in fails.

The OAuth callback listener of the MCP Inspector TUI, the Inspector's terminal interface, defaults to this address:

```text
http://127.0.0.1:6276/oauth/callback
```

Redirect URIs must match the registered value exactly, and an authorization server treats `localhost` and `127.0.0.1` as different URIs. Farida therefore registers the `127.0.0.1` form above.

The port is fixed on purpose. A pre-registered (static) OAuth client, a Client ID Metadata Document (CIMD) and an enterprise-managed identity provider (IdP) all need a redirect URI that is known in advance. Because the default stays the same, she registers it once and it works across sessions.